To search for employees in the Darwinbox HR platform from Claude, the listed tool is `darwinbox_active_employee_search`; for goals, it is `darwinbox_add_edit_goals`. Expense work has two entries, `darwinbox_add_unlinked_expenses_to_report` and `darwinbox_add_expense_report_comment`. These four names belong to the tool list that the Claude marketplace shows for the Darwinbox plugin, which is backed by Darwinbox's MCP server and acts with the signed-in user's own permissions.